**What question does Anthropic's effort comparison actually ask Claude? And should I keep it as my benchmark?**

It's an architecture question with a length cap:

```python
prompt = (
    "A team of 6 engineers runs a monolith with 40 deploys a "
    "week. Should they split it into microservices? Give a "
    "recommendation in under 200 words."
)
```

The Python example sends that text to Claude at each effort level, effort being the setting for how many tokens Claude spends on a response, and prints tokens and time.

Don't keep it as your benchmark. Replace it with real requests from your own app, because token counts depend on the prompt and the model. Then read Claude's answers at each level too, and choose a level from the answers and the numbers together.